**Two seconds can be shorter than a draft**

Two seconds may not be enough time for an agent to write a release note. If the simulated deploy is over before any draft exists, the short delay explains it. In the async tools tutorial for Claude Managed Agents (beta), the Python program starts the deploy in the background and requests the draft while it runs, but the work is simulated by `time.sleep(2)` inside the stand-in function `run_deploy`.